Server-side fallback on the Claude Messages API (beta) sends a refused request to another model, and that model may not offer every setting in the request. Three settings are affected: effort level, thinking type and fast mode. A fallback model that lacks the requested one uses its own default. The API returns no error for the substitution, so the answer can be produced under different settings from those the app sent.